**I keep hearing about skills, hooks, subagents and plugins in Claude Code. Is there one giant manual for all of this, or where do I learn to set each one up?**

Anthropic gives every Claude Code extension feature a guide of its own. You will find separate guides for CLAUDE.md, Skills, subagents, dynamic workflows, cross-session messaging, MCP, hooks, plugins and marketplaces. Each one contains setup instructions, examples and configuration options for that feature.

These extensions sit on top of Claude Code's built-in tools for file operations, search, execution and web access, which already cover most coding tasks. If you are new, begin with the CLAUDE.md guide, since that file holds your project conventions. Add the other extensions when a specific need for them comes up.